The operations dashboard for a bike-share company's support bot has one empty panel. Its developer wants to label activity records by kind and has been hunting for a standalone list of those kinds. The bot's requests go to `claude.googleapis.com`, which identifies Claude Models on Google Cloud (Anthropic managed), the offering where Anthropic operates the Claude API for a Google Cloud project.

What he needs are the offering's audit log types, and they are kept in the same reference as its IAM permissions and roles:

https://platform.claude.com/docs/en/api/claude-models-on-google-cloud-anthropic-managed-iam-permissions

One visit gives him the audit log types for the panel and lets him look up roles such as `roles/claude.viewer`. The reference is specific to the Anthropic managed offering. A request host such as `aiplatform.googleapis.com` would instead mean Claude Models on Google Cloud (Google managed), where Agent Platform IAM roles grant access.